### Three fallback models listed, strict tools, SDK tool runner. Are we covered?

*Our agent uses strict tool use through the SDK's beta tool runner, and I named three models in `fallbacks`. I'd call a refusal nearly impossible now. Am I missing something?*

Two things. Server-side fallback (beta, Messages API) doesn't promise another attempt when a schema is involved: with structured outputs or strict tool use, a refusal can come back with no further fallback attempt. Message threads add a second gap, because on a thread the API might skip a fallback model. The SDK's beta tool runner uses a thread by default, so your agent likely has one even if you never set it up.

Both conditions apply to your setup. Check for `stop_reason` equal to `refusal` before acting on a response.